**`agent: Explore` in a forked Claude Code skill**

`agent: Explore` runs a `context: fork` skill in Claude Code's built-in Explore agent.

```yaml
context: fork
agent: Explore
```

The built-in Explore and Plan agents start without CLAUDE.md and git status to keep their context small. A forked skill using `agent: Explore` therefore begins with the SKILL.md content and the agent's own system prompt, and none of your CLAUDE.md files. Everything the task needs belongs in the SKILL.md.